The `ads-change-approval` skill is included in the Ads Reporting & Optimization plugin that Automations.app lists in the Claude marketplace. Its description opens with the words "Draft only." The skill is for use when action approval and monitoring is the primary task. It sits among the plugin's 18 skills, which are described as read-only.